Bubble's builder ecosystem shipped Claude-powered apps through the no-code platform, according to Anthropic's case study, among them chatbots, content generation tools and document analysis workflows. Agency partners built Claude-powered templates and plugins that other Bubble users can deploy. Claude API integrations trended upward over the year before the case study, and Q1 2026 was the strongest quarter to date.